The database swap, which gives the restored database the current database's name, marks the limit for backing out of a Docker Compose restore in self-hosted Claude Managed Agents. Up to that point, two commands bring the new release back. In the old Compose directory, run:

```bash
docker compose down
```

Then, in the new Compose directory, run:

```bash
docker compose up --build -d
```